**Self-hosted Managed Agents environment: how do I rein in the web tools?**

*There's no networking config on self-hosted. Can I still block web search, or keep fetches to certain domains?*

Yes, and the controls live in the agent toolset, the tool configuration on the agent, not in the environment. Claude Managed Agents (beta) gives you two options for `web_search` and `web_fetch`:

- Set `enabled: false` on a tool to switch it off.
- Set `allowed_domains` or `blocked_domains` on a tool to restrict it by domain.

The domain restrictions are per tool, so `web_search` and `web_fetch` can each get their own list. These toolset settings work in both environment types, which includes `self_hosted`, where the environment's `networking` setting doesn't apply.